`code_execution_requests` is the response field in which the Claude API reports usage of the code execution tool. It sits inside `server_tool_use`, which is itself part of the `usage` object, next to the token counts:

```json
{
  "usage": {
    "input_tokens": 105,
    "output_tokens": 239,
    "server_tool_use": {
      "code_execution_requests": 1
    }
  }
}
```

In this JSON example, the call used 105 input tokens and 239 output tokens, and the code execution count is 1.